**New to self-hosted sandboxes in Claude Managed Agents. Where do I tune how memory files get synced? I tried looking for settings on the environment's config.**

You won't find them there: a self-hosted environment's whole config is `{"type": "self_hosted"}`. Syncing of memory stores is controlled on `EnvironmentWorker`, the SDK worker you run to execute tools and keep local memory directories reconciled with the store. It has two options for this. The sync interval sets how often reconciliation can happen, and delete propagation decides whether files removed locally are deleted from the store.

Where you set them depends on the SDK language:

- **Python:** the `EnvironmentWorker` constructor, or the `client.beta.environments.work.worker()` factory.
- **TypeScript:** the options object passed to `new EnvironmentWorker(...)`.
- **Go:** fields on `environments.EnvironmentWorkerOptions`.